Reading a period of Claude API costs that spans more than one response means repeating the call until nothing is left. With the legacy `GET /v1/organizations/cost_report` endpoint, each response signals whether to continue through `has_more`. While that field is true, the caller takes the opaque `next_page` value and sends it back as the `page` query parameter. On the last page `has_more` is false and the cursor is `null`. These fields show a page with more to come:

```json
{
  "has_more": true,
  "next_page": "page_MjAyNS0wNS0xNFQwMDowMDowMFo="
}
```